The Pipedrive connector's listing in the Claude marketplace gives five example prompts for sales work. One asks for "all open deals over €10,000 that haven't been updated in the last two weeks". Another creates a follow-up activity for next Monday and adds the day's meeting notes to a deal. The others find all contacts at Acme with recent interactions, move the Acme deal to the Proposal Sent stage with a Friday follow-up, and create a contact for Sarah Lee at TechCorp linked to the existing organisation.